**Local plaintext transcripts under `~/.claude/projects/`**

To make resuming a session possible, Claude Code saves each session's transcript on the user's computer as plaintext, in the `~/.claude/projects/` directory. These local copies are kept for 30 days unless the period is changed. By default that limit does not cover transcripts of sessions begun in, or last continued in, Claude Desktop or Cowork. The setting for choosing a different period is `cleanupPeriodDays`.